**We control both OAuth metadata documents, no internal client reads them, and we'd rather not create a new connector. What's our option for a tunneled MCP server in Claude Enterprise?**

Split metadata may fit. The authorization server's metadata and the MCP server's `/.well-known/oauth-protected-resource` then list one hostname for browsers and a tunnel hostname for Claude.

Check the two remaining cases first. If you prefer no tunnel hostnames in those documents, or your authorization server adds its own issuer to the redirect after sign-in (Keycloak does), use the Tunnel OAuth configuration connector setting instead. Split metadata is for when none of those cases applies.

It has costs: the `issuer` changes for each application that validates it, and connected members might still need to connect again.